Visual-first, story-driven language with a hashtag block is what an Instagram post should have when Claude drafts it with Anthropic's marketing plugin. A Twitter/X post should instead be punchy and concise and stay inside the character limit, while a LinkedIn post takes a professional framing and is broken into paragraphs so it is easy to read. This per-platform advice appears in the plugin's draft-content skill, published on GitHub in anthropics/knowledge-work-plugins.